Most days a municipal parks department's tree-survey assistant summarizes field notes. Once a season it must produce a full replanting plan, and the developer's workaround is to edit the saved agent beforehand and edit it back afterwards.

Claude Managed Agents offers a cleaner route. A session, meaning one stateful interaction with an agent, can override `model` at creation for that session only. To run at a specific reasoning level, put `effort` inside the override's `model` object:

```json
{"id": "claude-opus-5-6", "effort": "high"}
```

The level names are `low`, `medium`, `high`, `xhigh` and `max`, but the chosen one must be supported by the override's model, or the request returns a 400 error. Leaving `effort` out gives that model's default level.

Because the override replaces the agent's `model` object in full, any geography pin (`inference_geo`) that should stay in force has to be repeated in it.